**The poller's `drain` switch**

`drain`, spelled `Drain` in Go, decides what the work poller does when it finds nothing left to claim. The work poller is the SDK helper in Claude Managed Agents (beta) that polls a self-hosted environment's work queue and hands your code each claimed session: `work.poller()` in Python, `new WorkPoller()` in TypeScript and `environments.NewWorkPoller()` in Go. With `drain` turned on, an empty queue ends the polling. With it turned off, the poller stays up and waits for new work to arrive.